Andre teaches private music lessons and wants his reports to show up in Notion, but he hasn't linked his Notion account to Claude yet. He wonders whether he has to pick something else for now. Under the brand-style skill in Anthropic's Small Business plugin, which records how an owner wants outputs delivered, he can choose Notion anyway. When an owner picks Notion or Canva and that connector is not connected, the skill tells Claude to do three things. It stores the preference as chosen, `notion` in Andre's case. It says that deliverables fall back to visual artifacts, the styled pages viewed in place, until the connector is connected. It also offers to help connect it. The same handling applies to an owner who picks `canva` without the Canva connector.